**A handoff note from one session to the next**

On Fridays, a volunteer building a choir's sheet-music app types a summary of what Claude did so that Monday's session can begin sensibly. He would rather have Claude leave that note itself, and wants to know what a useful one contains.

For multi-session tasks, a freeform file such as `progress.txt` works well. Anthropic's example records what the session accomplished, the next step, and standing reminders:

```text
// Progress notes (progress.txt)
Session 3 progress:
- Fixed authentication token validation
- Updated user model to handle edge cases
- Next: investigate user_management test failures (test #2)
- Note: Do not remove tests as this could lead to missing functionality
```

No schema is needed, since the content is general progress and context. The "test #2" reference points to an entry in `tests.json`, a separate structured file of test statuses. He asks Claude to keep such notes and review them on each fresh start.